A developer moves a store's shopping assistant, built from the anthropics/commerce-agents repository, to a newer Claude model and wants to know why the conversation loop behaves differently afterward.

The repository's deployment guide (`docs/deployment.md`) names three traits of models after Claude 5.0, such as `claude-sonnet-5-5` and `claude-opus-5-5`. They sign their thinking over the conversation that came before it. They refuse a forced `tool_choice`. They also return any text written beside a tool call as a hidden thinking block.

The repository handles this with one config value, `append_only_history`. It is true for these later models, and it picks which turn loop the agent runs. The runtimes read the Claude version out of the config's `model` string, so a first-party 5.5 id such as `claude-sonnet-5-5` leads to the loop built for the 5.5 models.